Long chats at a used-car dealership's sales assistant made its developer uneasy, so she wrote a function that shortens old inventory lookups to one line before each new customer question. The assistant calls the Claude API with adaptive thinking, and every response is stored in a Python `messages` list.

That function should be removed. A thinking block is the part of a response that carries Claude's reasoning, and preserved thinking in the Claude API ties each such block to the content that came before it. Shortening an earlier tool result changes content that later thinking blocks are tied to. A multi-turn agent therefore leaves earlier messages as they are and puts new material at the end:

```python
messages.append({"role": "user", "content": question})
# after the request returns
messages.append({"role": "assistant", "content": response.content})
```

The thinking blocks themselves also go back unchanged. Editing or rebuilding them in the tool loop returns a 400 error.